Priya leads a team of eight on a payments service. Every week someone types the same note on their pull request telling the review agent to leave a generated file alone, and new hires never know to do it. She wants one set of rules that applies no matter who opens the pull request.

PR Steward, the agent that works on GitHub pull requests in repositories where it's on, supports repository-wide rules. Priya writes the rules in a file at this path:

```text
.claude/skills/steward/SKILL.md
```

She then merges the file to the repository's default branch. Both steps are part of the setup. The file sets how PR Steward behaves for everyone in that repository, which is what Priya needs. The **Instructions for Steward** setting on claude.ai covers only the pull requests that one person opens.